**Glossary: four terms for schema-bound output in the Claude API**

**Structured outputs.** The collective name for two Messages API features, JSON outputs and strict tool use. Nothing called "structured outputs" is declared in a request's tool list, because it is not a separate tool. It enhances the response format, the validation of tool parameters, or both. The promise is conditional: a response that finishes normally is valid and parseable against the JSON schema. A response that stops for another reason, such as `stop_reason: "refusal"` or `stop_reason: "max_tokens"`, may not match the schema or may be incomplete.

**JSON outputs.** The feature that controls the format of Claude's own reply. A direct `messages.create()` call turns it on with `output_config: {format: {...}}`. The canonical API-level parameter is `output_config.format`.

**Strict tool use.** The feature that holds a tool's inputs to that tool's schema. It is switched on per tool by adding `strict: true` to the definition:

```json
{
  "name": "search_database",
  "description": "Call this when the user asks for a stored record",
  "strict": true,
  "input_schema": {
    "type": "object",
    "properties": {
      "query": {"type": "string", "description": "Text to search for"}
    },
    "required": ["query"],
    "additionalProperties": false
  }
}
```

Claude Opus 5.6 and Claude Sonnet 5.6 allow up to 256 strict tools in a single request.

**`client.messages.parse()`.** The SDK method recommended for structured outputs, in preference to a direct `messages.create()` call, because it validates the response against your schema automatically. Some SDK methods, `.parse()` among them, also take a convenience parameter named `output_format`. That name is a shortcut in those methods, and `output_config.format` remains the parameter that the API itself treats as canonical.